Henrik maintains an open-source library and already keeps a count of test runs during his Claude Code sessions. He wants the session held back from finishing whenever that count is still zero.

The last step of the cross-event example in the plugin-dev toolkit's "Advanced Hook Use Cases" reference (hook-development skill) shows how. In that example a SessionStart hook sets `/tmp/test-count-$$` to 0, a PostToolUse hook increments it, and a script on the Stop event checks it:

```bash
#!/bin/bash
test_count=$(cat /tmp/test-count-$$ 2>/dev/null || echo "0")

if [ "$test_count" -eq 0 ]; then
  echo '{"decision": "block", "reason": "No tests were run"}' >&2
  exit 2
fi
```

If the file can't be read, the count defaults to 0. With no tests counted, the Stop hook blocks by doing two things: it writes `{"decision": "block", "reason": "No tests were run"}` to stderr through `>&2`, and it exits with code 2.